**Retrospective exercise: an Agent Skill that worked only for its author**

This hypothetical case concerns an Agent Skill, a set of instructions and files that Claude loads when they are relevant. The Skill reads a PDF report and opens an issue about it. Its author tried it once, with one model and a single MCP (Model Context Protocol) server, and then shared it. Teammates reported failures, and the review found three gaps.

**Gap 1: a bare tool name.** The instructions said to "use create_issue". Without a server prefix, Claude might fail to locate a tool, and the risk is greater when multiple MCP servers are available, as they were for the teammates. The fix is the fully qualified format `ServerName:tool_name`, which a Skill should always use to avoid "tool not found" errors:

```markdown
Use the GitHub:create_issue tool to create issues.
```

`GitHub` identifies the server, and `create_issue` identifies a tool within it. `BigQuery:bigquery_schema` follows the same pattern, pairing the `BigQuery` server with its `bigquery_schema` tool.

**Gap 2: an assumed package.** The line "Use the pdf library to process the file" treated the library as already installed. The corrected text states the dependency and shows its use:

````markdown
Install required package: `pip install pypdf`

Then use it:
```python
from pypdf import PdfReader
reader = PdfReader("file.pdf")
```
````

That install step is possible on claude.ai, which can install from PyPI. The Claude API offers no runtime package installation, so availability there needs checking in advance.

**Gap 3: thin testing.** One trial falls short of the pre-sharing checklist. The author should have created at least three evaluations, run the Skill with Haiku, Sonnet and Opus, tried real usage scenarios, and folded in team feedback, which applied here.